An AI impact assessment does not stand in for a fundamental-rights impact assessment (FRIA). Where EU AI Act Art. 27 or a regime equivalent calls for a FRIA, it remains a separate deliverable, so the template asks whether one is required. A second rule concerns companies whose `AI role` is `Both`, that is, provider as well as deployer: they must have a table that splits each obligation into "As provider" and "As deployer" columns. Both items appear in Section 6 of the default template in aia-generation, a skill of the ai-governance-legal plugin in anthropics/claude-for-legal.